The results screen of a board game café's tournament tool should show one bracket file. It shows dozens of items, including player lists uploaded weeks earlier. The cause is a Files API list call with no filter, which returns all files uploaded to the account.

Claude Managed Agents sessions can be singled out with `scope_id`. With that filter, List returns only the files that the given session wrote to `/mnt/session/outputs/`. The HTTP form is `GET /v1/files?scope_id=...`, and the fix in the TypeScript SDK looks like this:

```ts
const files = await client.beta.files.list({
  scope_id: session.id,
  betas: ["managed-agents-2026-04-01"],
});
```

The call includes the `managed-agents-2026-04-01` beta, and `session` is the tournament run's session. Two conditions decide whether a file is in the scoped result: this session wrote it, and it went to `/mnt/session/outputs/`. The unfiltered list remains useful for an account-wide view of uploads.